**Q: So I told my advisor I want to do impactful cell engineering, and now I'm stuck staring at a blank page. What would the bio-research plugin tell me?**

Your goal is the example that the Parameter Fixation Strategy skill, in Anthropic's bio-research plugin, uses for an under-constrained project. In "impactful cell engineering," nothing specific is fixed, and the skill names the problem as paralysis from too many options.

The remedy is to fix one meaningful constraint, and the skill offers three ways to do it. Option A fixes the CAR-T platform and looks for the best applications. Option B fixes autoimmune disease and looks for the best cell engineering approach. Option C fixes a specific rare disease and lets the methods emerge.